**I heard that turning on `disableLocalConfigCache` kills crash reporting in Claude Desktop. So no error data leaves the machine at all, right?**

Only the first half is correct. `disableLocalConfigCache` (since version 2.7032.0, settable only from the Enterprise Admin Console) makes Claude Desktop keep just your organization ID and restrictions on disk between launches. While it is on, the app's crash reporting does not start on those devices.

Other diagnostic data is governed by a different key. Error stack traces and performance timings still leave the devices unless `disableEssentialTelemetry` is on. To stop those as well, turn on `disableEssentialTelemetry` in addition to `disableLocalConfigCache`.